**Quick one: what's in a Compliance API session transcript?**

Three kinds of content: user prompts, assistant responses, and tool activity. That holds for local sessions (on users' machines) and for remote sessions (in the cloud).

Both transcript types leave out thinking blocks, images and other binary content, tool definitions, and MCP server configuration. A transcript can therefore show tool activity without the definition of the tool involved or the setup of the MCP server behind it. In local transcripts, a placeholder `text` block appears where binary content was omitted. The transcript endpoints serve Claude Enterprise data only.